**Incident review: a translation worker lost access to Claude Platform on AWS**

*What happened.* A worker that translates product listings calls Claude Platform on AWS with SigV4. Its IAM role ran for months with the AWS managed policy `AnthropicFullAccess`. An engineer then detached that policy and attached this custom one:

```json
{
  "Version": "2012-10-17",
  "Statement": [
    {
      "Effect": "Allow",
      "Action": ["aws-external-anthropic:CreateInference"],
      "Resource": "arn:aws:aws-external-anthropic:*:*:workspace/*"
    }
  ]
}
```

Every request afterward returned a 403 `permission_error`.

*Cause.* The gateway for Claude Platform on AWS calls AWS STS as the requesting principal to get a token for Anthropic. All callers therefore need `sts:GetWebIdentityToken` and `sts:TagGetWebIdentityToken`. `AnthropicFullAccess` had been supplying both, as `AnthropicReadOnlyAccess` and `AnthropicLimitedAccess` also do. The replacement granted neither.

*A fix that was rejected.* One responder proposed moving the worker to an API key. The STS requirement applies equally to API key callers, and a custom policy like this one would also need `aws-external-anthropic:CallWithBearerToken` on `"Resource": "*"`.

*Resolution.* The team kept the custom approach, since standard IAM syntax can grant or deny chosen `aws-external-anthropic` actions on chosen workspaces, and added Allow statements for both STS actions.

*Follow-up.* Before writing a custom policy, engineers now compare the need against the actions in all five policies that AWS provides for common access patterns:

- `AnthropicInferenceAccess`
- `AnthropicSelfHostedEnvironmentAccess`
- `AnthropicLimitedAccess`
- `AnthropicReadOnlyAccess`
- `AnthropicFullAccess`

Reviewers also confirm that each calling principal holds both STS actions.